Before her coding bootcamp adopts a new tool, instructor Adaeze writes down everything it can do, so that she can map each feature to a lesson. Her database unit covers setup, queries, structural changes, backups and looking at stored rows, and she wants one Claude Code add-on that touches all of them.

The Prisma plugin for Claude Code lists five key capabilities that line up with her unit:

- creating and configuring databases
- executing queries and analyzing results
- managing schema migrations, the changes to a database's structure
- handling backups and connection strings
- opening Prisma Studio to browse data

The plugin works with Prisma Postgres databases through conversational prompts. For the browsing lesson, Adaeze can show students one of the listing's own examples: "Open Prisma Studio and show me the data in my users table".